**Warning signs that point to a short idea**

An auditor change or a restatement counts as an accounting red flag when hunting for stocks to bet against. Other signs include insiders selling, margins being squeezed, revenue that falls or grows more slowly, and receivables or inventory climbing relative to sales. A stock may also trade at an unjustified premium to its peers, or carry high short interest while fundamentals deteriorate. Anthropic groups these seven signals as the short screen of the idea-generation skill in anthropics/financial-services.